On a freshly provisioned Linux machine, a data scientist opens a Code session over SSH in Claude Desktop and reads that shell commands on the host "are running outside your organization's sandbox, which couldn't start". She forwards the message to the help desk.

This message comes from Claude Desktop's sandbox status check (version 2.26454.0 or later), which asks Claude Code on the host about the sandbox from the organization's policy. The matching `reason` in the event that the organization's collector receives is `cannot_start`. It means that the sandbox is turned on but isn't running, for example because a Linux host lacks Claude Code's sandbox dependencies.

The help desk should check the host first. After that, they install the sandbox dependencies on it, and she starts a new session. Until then her session continues, and shell commands can run outside the sandbox.